**Where does the litigation plugin save my setup answers, and am I stuck with them?**

You are not stuck with them. The cold-start-interview skill of the litigation-legal plugin, in Anthropic's claude-for-legal GitHub repository, runs the setup interview and writes your answers into a practice profile. It tells Claude to close setup by giving you the location of that profile:

```
~/.claude/plugins/config/claude-for-legal/litigation-legal/CLAUDE.md
```

The closing note describes it as "a plain text file you can read and edit directly" and adds that "Anything you answered can be changed." So you can open the file, see exactly what the interview captured about your practice, and revise any answer after setup is finished.